After tuning the prompt of a Claude-powered app, a developer may want to rerun the whole search over models and effort levels. The cost-reduction procedure allows a single extra test instead. A cheaper pairing of model and effort that passes while costing less than the incumbent is promoted to the final confirmation run; any other result leaves the incumbent in place. This one-cell check is the post-prompt re-probe, Step 4 of the search.